Sofia's parser grabs the first item in the response and assumes it holds the answer. That assumption is fragile, because a Claude reply may be preceded by a thinking block. The classifier in the Claude Cookbook guide "Classification with Claude", which calls Claude Haiku 5.5 through the Anthropic Python SDK, avoids the problem by filtering `response.content` on block type. It joins only the blocks whose `type` is `"text"`, then keeps whatever comes after the opening tag.

```python
text = "".join(b.text for b in response.content if b.type == "text")
label = text.split("<category>")[-1].strip()
```

This works with a prompt that asks for the label between `<category>` tags and a request that sets `stop_sequences=["</category>"]`. The stop sequence trims the closing tag, so the text reads `<category>Label`. Splitting on the opening tag, taking the last piece and stripping whitespace leaves Sofia with the bare label.